**Runbook: turning a Claude API usage report into a batch-processing ceiling**

Use this procedure during a cost review to find the savings ceiling, the most that moving traffic to batch processing could save.

1. **Check the platform.** Availability on the first-party Claude API doesn't carry over automatically to Bedrock, Vertex, Foundry or other platforms. If batch isn't supported where the application runs, record it as skipped, with that reason, and stop.
2. **Set the by-model view aside.** Usage grouped by model mixes traffic that can wait with traffic that can't, so it cannot size this lever.
3. **Group by `service_tier`.** This shows what is already batched. Exclude it, since only standard-tier spend is in scope.
4. **Narrow `time_bucket_width`.** Finer buckets expose scheduled spikes, which point to candidates.
5. **Ask the application's owner.** The data suggests candidates, but the owner has to say which traffic tolerates delay. Batch adds latency, so any request whose response someone is waiting for stays out.
6. **Halve what remains.** The ceiling is 50% of the standard-tier spend on traffic nobody is waiting on. Confirm the batch discount on the Pricing page first, because it may have changed.
7. **Decide whether it merits an eval cycle.** An eval cycle means running the change against the project's evaluation, and those runs cost real API money. If the ceiling is a small fraction of the bill, or would not pay back the runs and the engineering effort, leave batch off the shortlist. Most levers miss this bar on any given workload.
8. **Label the number.** The ceiling is for planning and ranking. The saving that gets reported as a result is the one measured when the change is validated on the application's own traffic.